**Q: I've called plenty of APIs, so just the essentials: which headers does the Claude for Government Analytics API want, and is there anything that will trip up my HTTP client?**

Two headers. Put your admin API key in `x-api-key`, and, while the Analytics API is in beta, send the `anthropic-beta` header on every request. This request returns token usage for each model:

```http
GET https://<claude-for-government-host>/gateway-api/v1/organizations/analytics/usage?starting_at=2026-10-31T00:00:00Z&ending_at=2026-11-07T00:00:00Z&group_by[]=model
x-api-key: <your-admin-api-key>
anthropic-beta: analytics-usage-cost-2026-08-24
```

The placeholder host is the domain name in the address of your organization admin portal. Watch the timeout: a response can take close to a minute, so set your client's timeout to at least 60 seconds.